**Grabbing Claude's answer without mouse selection**

*I use Claude Code over SSH a lot, and highlighting text by hand is a pain. Can I copy one code block, or an answer from a few turns back?*

`/copy` handles both. By itself it copies the last assistant response to the clipboard. Add a number `N` for the Nth-latest response:

```
/copy 2
```

That copies the second-to-last one. When code blocks or blockquotes are present, Claude Code shows an interactive picker where you select individual blocks or the full response. For your SSH sessions, press `w` in the picker, which writes the selection to a file in place of the clipboard.